Five tool names appear under the "Tools" heading of one Claude marketplace listing: `read-api`, `write-api` and `delete-api`, together with `lookup-api-spec` and `list-aem-environments`. They belong to the Adobe Experience Manager plugin, which users add to Claude to manage content in Adobe Experience Manager (AEM). These five make up the full set of tools that the listing shows for the plugin.